**Showing the agent's words from a Managed Agents stream in Rust**

Displaying what the agent says during a Claude Managed Agents session means picking its messages out of the beta event stream and unwrapping their content blocks. The string sits in `block.text`, inside each `BetaManagedAgentsAgentMessageContentBlock::Text(block)` found while iterating over `message.content`. The event that supplies `message` is `AgentMessage`. Here `event` is a value returned by `stream.try_next()`.

```rust
use anthropic::types::beta::sessions::events::{
    BetaManagedAgentsAgentMessageContentBlock, BetaManagedAgentsStreamSessionEvents,
};

if let BetaManagedAgentsStreamSessionEvents::AgentMessage(message) = event {
    for block in message.content {
        if let BetaManagedAgentsAgentMessageContentBlock::Text(block) = block {
            println!("{}", block.text);
        }
    }
}
```